Halfway through generating a test suite for her shop's checkout code, Beatriz sees Claude Code stop with `Usage credits ran out before the response was finished.` The next day her business partner gets a similar line, `Out of usage credits · waiting for auto-reload`. They want to know whether both call for the same reaction.

The remedy is the same, but the timing differs. For `Usage credits ran out before the response was finished.`, the fix in Claude Code is to add usage credits.

For `Out of usage credits · waiting for auto-reload`, there is a wait first. Her partner lets that wait pass and adds usage credits if the request still fails afterward. Beatriz adds credits now, while her partner sees how the request turns out before doing anything.